A team lead whose group has gone through "Introduction to Claude Tag" on Claude Academy has a specific follow-up to take. General resources such as "Best practices for working with Claude Tag" are suggested for anyone, but one item is aimed at the lead in particular. That item is the course called "Building Effective Human-Agent Teams."